**Worked example: three organizations plan CMEK**

Customer-managed encryption keys (CMEK) let an organization supply its own cloud key, which Anthropic uses to encrypt certain data at rest. Three eligible organizations have each asked their Anthropic account team to turn on this optional feature. Each now works out its key service and who performs the setup.

**Organization A** opens the Claude Console and sees **Account managed by AWS** in the sidebar. That label marks it as a Claude Platform on AWS organization. Its key goes in AWS KMS, yet the general AWS KMS instructions are the wrong ones to follow, because Claude Platform on AWS has a setup of its own. The person doing the work needs the Admin role.

**Organization B** uses Claude Models on Google Cloud (Anthropic managed). An engineer suggests a key in Azure Key Vault. That doesn't fit: Azure Key Vault, like the general AWS KMS setup, serves Claude Platform and Claude Enterprise. This product uses Google Cloud KMS keys, and setup calls for Claude Admin (`roles/claude.admin`).

**Organization C** uses Claude Enterprise. It may hold its key in AWS KMS, Google Cloud KMS, or Azure Key Vault, since all three support Claude Enterprise. An Owner or Primary Owner has to set it up.

Had Organization C been on Claude Platform, the same three services would be available, but the required role would be Organization Admin, and the workspace with the key would have to retain data.